# Choosing a configuration channel for a custom collector in direct provider deployments

A direct provider deployment of Office agents, Claude's Microsoft Office add-in, authenticates against the organization's own model provider (Amazon Bedrock, Google Vertex AI, or a gateway) instead of Claude.ai. It can name a custom OpenTelemetry collector through any of three channels, each carrying the same two keys, `otlp_endpoint` and `otlp_headers`. The channels cover Microsoft Office deployments only; Google Workspace add-ins are configured separately.

**Start with the plugin if you can.** The claude-for-msft-365-install plugin for Claude Code, kept in the anthropics/financial-services GitHub repository, is the recommended and fastest route. It guides you through generating the manifest, registering Entra extension attributes, and standing up a bootstrap endpoint, with both keys pre-wired.

For manual setup, choose by scope:

- **One collector for everyone:** use the manifest URL parameter. Add the keys, URL-encoded, to the query string of the taskpane URL in your custom add-in manifest. Everyone who installs that manifest gets the configuration.
- **Values stored per user in the directory:** use an Azure Entra ID directory extension. Register the keys as extension attributes, assign them through Microsoft Graph, and the add-in reads `extn.otlp_endpoint` and `extn.otlp_headers` from the user's ID token by Nested App Authentication (NAA). The manifest URL parameters must include `entra_sso=1`.
- **Values served by your own endpoint:** use the bootstrap response. A bootstrap endpoint is a JSON endpoint you host that the add-in calls at startup, and it returns the keys in its body.

When several channels supply a value, the add-in reads manifest parameters first, Entra claims second, and the bootstrap response last. Each later channel overrides the earlier ones, so the bootstrap response wins.